Producers at a podcast network attach episode audio and show notes when they chat with Claude. The developer who screens those requests has sketched a pipeline to decode each upload and transcribe it herself.

A prompt frame gives her nothing to decode. In Inference hooks, available only to Claude Enterprise organizations, the prompt frame is the request Anthropic sends her AI security server before inference starts, and it never holds raw attachment bytes. Each upload appears as an `attachment` block:

```json
{
  "type": "attachment",
  "file_name": "q2-report.txt",
  "media_type": "text/plain",
  "size_bytes": null,
  "text": "Q2 revenue grew 14% quarter over quarter..."
}
```

`file_name` is the original name or path, `media_type` the media type, and `size_bytes` the original file's size. `text` holds text content when available, such as extracted document text, an audio transcript, or link metadata. Her rules should read `text`, allowing for `null`.